Whether a newly added MCP connector uses OAuth, static headers or no authentication can be read from the Claude Compliance API activity feed, provided the request that added the server declared it. If the request made no such declaration, the information is missing from the activity. The possible values are `oauth`, `static_headers`, `no_auth` and `unspecified`, and they appear in the optional `auth_method_type` field of the `mcp_server_created` activity returned by GET `/v1/compliance/activities`.